A workspace's open Safety Cases set a precondition for changing or removing its customer-owned bucket in Enterprise Frontier Safeguards (EFS, in beta). Respond to each open case, which your team does by creating a file such as `<organization ID>/review-responses/<case_id>.json` in the bucket. Then wait until the cases close. Only after that should you point the workspace at a different bucket or take the bucket away. If the bucket change comes first, Anthropic might not read your response file.